A community theater's ticket-sales recap fires on the first of each month, and the board meets tomorrow to decide whether to keep it. The developer needs real output today.

A scheduled Claude Managed Agents deployment can be triggered by hand, with no wait for its first firing:

```
POST /v1/deployments/{id}/run
```

That manual run also serves as the smoke test for the deployment. To collect the results, she takes the latest `deployment_runs` entry and reads its `session_id`. The ID gives her the session's Console URL, and it scopes the file listing that returns the artifacts:

```python
files.list(scope_id=session_id)
```

Deployments are newer than the rest of Managed Agents, so before using `client.beta.deployment_runs` in Python she confirms that her SDK has them with `hasattr(client.beta, "deployments")`.